Autocomplete offers nothing. The developer of a Java genealogy-notes app knows that a Claude API reply contains a field with no documentation, yet the response object has no method named after it. He is about to send the request a second time by hand just to parse the JSON.

The Anthropic Java SDK makes that unnecessary. Calling `_additionalProperties()` on the response returns its undocumented properties as a `Map<String, JsonValue>`, and an ordinary map lookup by name retrieves the one he wants. `JsonValue` is the SDK's class for a JSON value, imported from `com.anthropic.core`.

```java
import com.anthropic.core.JsonValue;
import java.util.Map;

Map<String, JsonValue> additionalProperties = client
    .messages()
    .create(params)
    ._additionalProperties();

JsonValue secretPropertyValue = additionalProperties.get("secretProperty");
```

The key `"secretProperty"` is a placeholder for the field's real name.